**Refusals and client-side retries on the Claude API**

A refusal is a response in which a Claude model declines a request. The Claude API marks it by setting `stop_reason` to `"refusal"`, which gives application code a single field to test. A decline from one model is often not final, because a different model can usually answer the very same request. The feature called refusals and fallback is built on that observation.

A fallback can happen in two places. With server-side fallback the retry happens on the server side, while a client-side retry is code that the developer writes. Writing it yourself makes sense in two situations: the application needs custom logic around the retry, or the model being called has no server-side fallback. Claude Haiku 5.5 belongs to the second group, so an application built on it that wants a second attempt has to make that attempt itself.

The technique is a walk down an ordered list of models. The code sends the request to the first model, checks for a refusal, and if it finds one sends the identical request to the next model. It stops at the first model that does not refuse. A typical list has two entries, `claude-haiku-5-5` followed by `claude-sonnet-5-5`.

Two outcomes follow. If Claude Haiku 5.5 declines and Claude Sonnet 5.5 answers, the final response carries an ordinary stop reason such as `end_turn`. If every model on the list declines, nothing replaces the last refusal: the loop finishes with `stop_reason` still equal to `refusal`, and the application displays a message of its own to the user.